One address leads to the detailed write-ups of many Claude model generations: https://platform.claude.com/docs/en/resources/overview. From there, a reader can open the document for Claude 2, the one covering Claude Opus 5.6 and Claude Sonnet 5.6, or the cards for models in between, such as Claude Opus 4.8 and Claude Haiku 4.5. Some of these documents are titled system cards and others model cards. In the Claude Platform documentation, this collection is the page called Model cards.